Firewall rules at a courier dispatch company require the developer to name every outbound URL the backend will call. She has penciled in one address for sending route sheets to Claude and a second for checking which files exist.

One address covers both. In the Files API used with Claude Managed Agents, the collection path `/v1/files` changes behavior with the HTTP method:

| Method | Path | Effect | TypeScript SDK call |
|---|---|---|---|
| `POST` | `/v1/files` | Uploads a file | `client.beta.files.upload({ file })` |
| `GET` | `/v1/files` | Lists files | `client.beta.files.list(...)` |

The listing optionally takes a `scope_id` query parameter, as in `/v1/files?scope_id=...`. With it, results narrow to files that one session wrote to `/mnt/session/outputs/`; without it, every file uploaded to the account appears. The filtered SDK form is `client.beta.files.list({ scope_id, betas: ["managed-agents-2026-04-01"] })`.